**A test report pasted into a user `text` block**

Wrapping a finished test report in a plain user `text` block, or adding it to the `system` prompt, moves tool output out of the place meant for it. The report should go back as a `tool_result` block and be regarded as untrusted, even though the application's own tool produced the block. That distrust extends to the initial answer to the call and to other tools' output during the wait. These are handling rules for async tools on the Claude Messages API.